A recruiter using an agent-powered hiring app sees a prompt to sign in to a scheduling service. He presses the app's Stop button, which sends a `user.interrupt` event, then changes his mind, completes the sign-in and clicks Done. The tool still shows an error, and he files a bug.

The behavior is expected in Claude Managed Agents on Amazon Bedrock (beta API). The prompt came from an `agent.mcp_elicitation` event, which an MCP server triggers when it needs a person to act before finishing a tool call. Once a `user.interrupt` reaches the waiting thread, that tool call ends with an error result, and the service applies no answer sent afterward.

The app's developer should close the prompt after such an interrupt. To check what happened, she can use List Events: it holds a `user.mcp_elicitation_response` only when the service applied that answer.